**Why did Epic's Seth Hain say AI had started to feel qualitatively different?**

Speaking with Anthropic at "The Briefing: Enterprise Agents", Hain, Epic's SVP of R&D, contrasted two periods. Going back 12 to 24 months, AI helped in segments of a day or workflow, such as a physician completing notes from the exam-room conversation or Epic staff finding information in a knowledge base. That help was narrow, so people spent roughly the same total time and couldn't insert truly new work. He thought this had started to shift in the last eight to 12 weeks. Moments when a human had to jump in had become fewer, leaving a contiguous block in which agents could work and produce a result somebody could engage with.